You know an agent by its file path in the repository, but `ant beta:sessions create` asks for an agent ID and an environment ID. After the files have been applied to Claude Managed Agents with the `ant` CLI's `ant apply`, the path leads to the ID: find the `resources` entry that carries the file's name, such as `./agents/summarizer.md`, and read its `id`. The file containing those entries is `claude-lock.json`.